Which username does Claude Desktop log in with on a saved SSH connection that an admin deployed? For users signed in with a Claude account, the last fallback is the local username. Ahead of that comes the `User` value for the host in the person's own `~/.ssh/config`. Both are bypassed when the connection itself names a user, which an admin does by writing a `user@` prefix on the `sshHost` value of the `sshConfigs` entry in Claude Code's managed settings.